Ferry passengers chat with a timetable assistant that calls Claude Sonnet 5.5 through Converse on Amazon Bedrock (bedrock-runtime). When a sailing is cancelled, the developer wants to give Claude a new operator rule in the middle of the chat without rewriting the opening prompt.

A mid-conversation system message does this job. It is a `{"role": "system"}` entry appended to `messages`, and it leaves the cached prefix of the prompt unchanged while still counting as a system instruction. Converse, however, is not a route for it. On Amazon Bedrock (bedrock-runtime) the feature works through InvokeModel only.

Claude Sonnet 5.5 is a supported model on that platform, so the model can stay and the call has to move to InvokeModel. The developer then places the system message directly after the passenger's latest `user` turn, either ending the array or preceding an `assistant` turn. It cannot be the first entry in `messages`.